**Our data model ties each Linked billing link to the individual who clicked approve. Is that right, and who on the customer side can manage the link afterward?**

Tie it to the organization instead. In Linked billing, a beta feature of Claude Platform OAuth in which a customer's Claude organization pays for usage that your app bills to it, the connection is held by the entire organization. It survives the approver's departure.

Management happens on the Linked platforms page in the customer's Claude Console. Any member with the Admin or Billing role can view your app's cost for the current month and set a spend cap for it there. Unlinking takes three steps: click your app, click **Unlink**, and confirm in the dialog box.